# Forum thread: "I made my own CA, so why is the key in my MCP tunnel deployment?"

**Question.** I'm installing the tunnel stack for an MCP tunnel in Claude Enterprise. I can't give this deployment a setup token, so I picked "your own CA" and created the certificate authority myself. I assumed the CA key would stay with me, but this option puts it in the deployment. Did I choose wrong, and do I still need any token?

**Accepted answer.** That is how the option works. With your own CA, the key is in the deployment, and the stack's setup component issues and renews the server certificate for the stack's proxy. If the key has to remain outside the deployment, you need "your own server certificate", where the key stays in your own certificate system and you issue and renew the certificate.

Whether you chose wrong depends on your reason. Your own certificates are meant for four situations:

- The deployment can't receive a setup token or access to `api.anthropic.com`.
- The CA key must be kept out of the deployment (requires your own server certificate).
- You deploy with `kubectl apply` or Kustomize (also requires your own server certificate).
- Several clusters should share one CA.

If only the first describes you, your own CA covers it. Someone who matches none of the four should use a setup token.

On tokens: yes, you still need one. With either own-certificate option the stack needs a connect token. It does without a setup token and without access to `api.anthropic.com`, because an Owner or Primary Owner adds the CA in claude.ai.